Every new contributor to Lena's open-source mapping library trips over the same hidden trap: one step has to happen before another, and nothing in the code says so. She wants a place to warn Claude about it.

That place is the Gotchas section of CLAUDE.md, the file that carries project memory for Claude. The templates reference of the claude-md-improver skill, in Anthropic's claude-md-management plugin, describes Gotchas as documenting non-obvious patterns, quirks and warnings, and gives three placeholder lines:

```markdown
## Gotchas

- <non-obvious thing that causes issues>
- <ordering dependency or prerequisite>
- <common mistake to avoid>
```

Lena's trap is an ordering dependency, so it fits the second line. She states which step comes first, in one line, since the same reference favors one line per concept when possible. Other surprising behaviors that cause issues and mistakes that people commonly make go on their own lines.